**Q: Is there a way to get a Claude Files API file's contents as plain text in C#, or is it streams only?**

Both are available. `client.Files.Download` in Anthropic's C# SDK accepts the file's ID as a string and returns an `HttpResponse`. That response object offers two readers: `ReadAsString()` gives the content as text, and `ReadAsStream()` gives it as a stream.

```csharp
AnthropicClient client = new();

using var download = await client.Files.Download("file_011CNha8iCJcU1wXNR6q4V8w");
await using Stream body = await download.ReadAsStream();
```

The sample takes the stream route, which suits copying the content into a local file. For text, call `ReadAsString()` on `download` in place of `ReadAsStream()`. Since the Files API is out of beta, `client.Files` needs no beta header, provided you are on SDK 12.41.0 or later.